When a Windows program built on the Zoom Video SDK reports "DLL not found", the likely reason is that the SDK's DLLs never got copied, and copying the SDK `bin\` folder into the build output fixes it. Two other symptoms have similarly short diagnoses: an abstract class error comes from missing delegate methods, and general build errors come from the order of includes or from absent headers. All three diagnoses appear in the Quick Diagnostic Checklist of the Video SDK Windows troubleshooting guide in the Zoom plugin for Claude.